The standard plugin structure described in anthropics/claude-plugins-official places everything under a `plugin-name/` folder. The file `.claude-plugin/plugin.json` holds plugin metadata and is required. Four items are optional: `.mcp.json` for MCP server configuration, `commands/` for slash commands, `agents/` for agent definitions and `skills/` for skill definitions. A `README.md` supplies the plugin's documentation.